**Q: Keyword filters are too blunt for my inbox. Does the email-agent demo in claude-agent-sdk-demos have a listener where Claude reads the mail, and does Claude see the whole message?**

The TypeScript example `smart-classifier.ts` is the one you want. Its id is `smart_classifier`, its name is "AI Email Classifier", and it runs on `event: "email_received"`, using Claude to classify and categorize each incoming email.

Claude doesn't get the full body in this example. The prompt includes the sender, the subject and only the first 500 characters of the body. It opens like this:

```typescript
prompt: `Classify this email and suggest actions:

From: ${email.from}
Subject: ${email.subject}
Body: ${email.body.substring(0, 500)}
...`
```

The rest of the prompt asks for a category, a priority level, a suggested action, brief reasoning and any suggested Gmail labels.